**Reading a retrieved external key config**

Code that parses a retrieved CMEK external key config in the Claude API can expect a shape like the JSON below, with an identifier, an attachment object, two timestamps, a display name, a geo value, provider settings, a type marker and a user profile ID. This is the example 200 body of the beta Get External Key endpoint.

```json
{
  "id": "ekey_01SDCCSbTxrXDpWc1phhtcfK",
  "attachment": {
    "type": "attached"
  },
  "created_at": "2024-10-30T23:58:27.427722Z",
  "display_name": "prod-us-key",
  "geo": "us",
  "provider_config": {
    "kms_arn": "arn:aws:kms:us-east-1:111122223333:key/abcd1234-5678-90ab-cdef-000011112222",
    "type": "aws",
    "region": "us-east-1",
    "role_arn": "arn:aws:iam::111122223333:role/anthropic-cmek"
  },
  "type": "external_key",
  "updated_at": "2024-10-30T23:58:27.427722Z",
  "user_profile_id": "uprof_01SDCCSbTxrXDpWc1phhtcfK"
}
```